**Q: Splitting a slow MCP tool into start, status and result tools seems to solve everything. The agent can just poll. What's wrong with that?**

The agent doing the polling is the problem, according to SEP-1686, the Model Context Protocol (MCP) tasks proposal created on 2025-10-20. Tools are generally expected to be orchestrated by an agent, so a split into `start_long_running_tool`, `get_long_running_tool_status(token)` and `get_long_running_tool_result(token)` produces agent-driven polling. The proposal called that both unnecessarily expensive and inconsistent, since it relies on prompt engineering to steer the agent to poll at all.

The split also trades one uncertainty for another. With a single `long_running_tool`, the client could not know whether a response would ever come. With the split version, the application cannot know whether the agent will orchestrate the tools according to the server's specific contract.